`model_binding_mismatch` entries come from the model check in Claude's preserved thinking, which asks whether the model now handling a request reads thinking blocks from the model that produced them. After a mid-conversation model switch these entries are expected and unbilled. They should not be mistaken for `prefix_binding_mismatch` entries, which come from the prefix check on whether the conversation before a block is unchanged. Only the latter indicate a problem in the harness.